**Q: I assumed Lead Maintainer was just the last rung you climb to in MCP after Core Maintainer. If I contribute long enough, can I get there?**

Time served doesn't open that role. Lead Maintainer is a founding role in the Model Context Protocol project, held only by the founders and their successors. Its access is wider than that of any other role on the Contributor Ladder: administrative rights on all repositories and also on infrastructure, where a Core Maintainer's administrative rights cover all repositories. The authority attached to the role is defined in the Governance document. Core Maintainer works differently, since it comes by invitation after sustained contribution as a Maintainer.